**Q: I assumed schema-enforced tool inputs were an Opus perk. We route some requests to Haiku and Sonnet, so are those left out?**

They aren't. Strict tool use on the Claude API (`strict: true` on a tool definition, which makes tool inputs follow your JSON Schema) is supported across all three families:

- Opus: `claude-opus-5-6`, `claude-opus-5-5`, `claude-opus-5`, `claude-opus-4-8`, `claude-opus-4-7`, `claude-opus-4-6` and `claude-opus-4-5-20251101`
- Sonnet: `claude-sonnet-5-6`, `claude-sonnet-5-5`, `claude-sonnet-5` and `claude-sonnet-4-6`
- Haiku: `claude-haiku-5-5` and `claude-haiku-4-5-20251001`

Match your router's model IDs against these lists exactly. Separate structured outputs guidance exists for Claude 5.5 and earlier models, so read it if your routing includes any of those. The guarantee that `input` matches `input_schema` applies when the stop reason is `tool_use`.